**A web page our agent fetched contained injected instructions, and they now sit in an old tool result. "Never edit history" means I have to leave them, right?**

No, remove them. On Claude API models with preserved thinking (Claude Mythos 5.2 and Sonnet 5.5+, among others), a `thinking` block stays valid only while the conversation before it matches what produced it, so deleting earlier content is normally discouraged. Injected text, secrets and personal data are the exception. Take them out, even though the edit invalidates the thinking blocks that follow it.

The exception does not stretch to saving money. Snipping turns, pruning old tool results or dropping content after a cache breakpoint to reduce cost is prefix surgery, a Tier 4 ("stop") cause. It has no workaround, and the fix is to stop doing it.